`computer_toolset_20260801` is the toolset that provides computer use on Claude Fable 5.2 and Claude Mythos 5.2. Its predecessor, the `computer_20251124` tool, draws a 400 `invalid_request_error` from either model on all platforms but one. Amazon Bedrock is the exception, and both models accept the earlier tool there. With Bedrock's InvokeModel API, put the beta value in the request body:

```json
{"anthropic_beta": ["computer-use-2025-11-24"]}
```